**We still run claude-opus-4-6 and claude-haiku-4-5-20251001. I heard Linked billing only covers the newest models. Must we migrate first?**

No, both are supported. Linked billing, the Claude API beta that bills requests to a customer's own Claude organization, works with these models:

- **Fable:** `claude-fable-5-2`, `claude-fable-5-1`, `claude-fable-5`
- **Mythos:** `claude-mythos-5-2`, `claude-mythos-5-1`, `claude-mythos-5`, `claude-mythos-preview`
- **Opus:** `claude-opus-5-6`, `claude-opus-5-5`, `claude-opus-5`, `claude-opus-4-8`, `claude-opus-4-7`, `claude-opus-4-6`, `claude-opus-4-5-20251101`
- **Sonnet:** `claude-sonnet-5-6`, `claude-sonnet-5-5`, `claude-sonnet-5`, `claude-sonnet-4-6`
- **Haiku:** `claude-haiku-5-5`, `claude-haiku-4-5-20251001`

Compare any other model ID that your product uses against this list before you bill customers for it.